**Why Claude Code animations stopped moving on a Mac**

If most animations in Claude Code hold still on a Mac, the system's own preference is the likely reason. On December 18, 2026, version 2.1.353 made Claude Code follow the Mac's Reduce Motion setting whenever it is on. Restoring the movement takes one change inside Claude Code: run `/config` and switch off the option named "Reduce motion".